`BetaAbstractBrowserToolset20260801` is the base class for the browser toolset in the Anthropic Python SDK. A developer subclasses it so that Claude can drive a real browser, and the SDK also includes an async twin of the class. The browser toolset has its own options, policies and result types, plus guidance on running it safely. It counts as a runnable toolset, so a runner created by `client.beta.messages.tool_runner()` keeps the toolsets it started with: `runner.add_tools()` and `runner.remove_tools()` cannot add or remove it during a run.